Deploy logs at a ticketing startup are full of opaque identifiers, and an engineer cannot tell which refers to a plugin, a build, or a catalog. She also wants to see whether staff are on the newest build. The Claude Enterprise Plugins API marks each kind of ID with a prefix. A plugin's `id` starts with `plugin_`, and its `marketplace_id` starts with `marketplace_`. Version IDs start with `pluginver_`, and the plugin object holds two: `served_version_id`, the version members are served, and `latest_version_id`, the newest version. When the two differ, members are not on the newest build. The boolean `served_version_pinned` reads `false` until the plugin is pinned and `true` from then on.

```json
{
  "id": "plugin_...",
  "marketplace_id": "marketplace_...",
  "served_version_id": "pluginver_...",
  "latest_version_id": "pluginver_...",
  "served_version_pinned": true
}
```